Point-of-sale terminals in a chain of garden centers run a C# plant-care helper that gets reinstalled only once a year. When the developer hears that a newer Claude API version is out, she worries that the terminals will switch to it overnight, before anyone has tested them.

They won't switch on that news alone. The helper uses the Anthropic C# SDK (the `Anthropic` NuGet package), whose requests use the Claude API version that was current when the installed major version was released. As long as the terminals stay on that major version, they keep that API version, even after a later one appears. A build on a major version earlier than 13.0.0 doesn't start using `2026-10-21`, because 13.0.0 is the first version to use it. The change happens when she upgrades to a new major version and ships that build.